Claude Sonnet 4 proved essential to the workflows of CRED, an Indian fintech platform, because of its ability to break complex problems into actionable steps. Anthropic's customer story on CRED also states that the model outperformed other models in iterative development workflows, particularly the Build-Test-Fix loop. That advantage ensured greater accuracy and reliability, which the story calls critical factors for a fintech platform handling sensitive financial data.